**A scrambled screen and a half-typed message**

Half of a QA tester's Claude Code window has gone blank while she is writing a long prompt. She is about to type `/clear`, but that command starts a new conversation. In fullscreen rendering (a research preview), the key for a garbled or partially blank display is `Ctrl+L`. It redraws the screen and leaves both the conversation and her input in place.

`Cmd+K` does the same thing as `Ctrl+L` when the terminal passes it through to Claude Code. iTerm2 is different: it handles `Cmd+K` itself and clears its own screen. Claude Code then detects the cleared screen and repaints the conversation. These keys behaved differently before Claude Code v2.1.280.